**Stock versus tuned Claude Code: the comparison planned for "How we Claude Code"**

A side-by-side test was the final step planned for "How we Claude Code", a workshop led by Anthropic's Thariq Shihipar. Participants were to give Claude Code the same task under two conditions, which Anthropic called "stock" and "tuned", and judge the difference firsthand.

| | Stock run | Tuned run |
|---|---|---|
| Tool | Claude Code | Claude Code |
| Task | The workshop task | The same task |
| Setup | Without the workshop's configuration | Configured the way Anthropic does internally |
| Elements added | None | Project context files, custom commands, hooks, subagents |

The tuned column depended on the work that came before it. Participants were first to set up a real repo, meaning a code repository, following the approach Anthropic uses inside the company. That setup covered project context files, custom commands, hooks, and subagents. According to Anthropic, the aim was to show how its engineers "actually use Claude Code day to day."

The order of the exercise was therefore configuration first and comparison second. Anthropic's wording for the second step was: "Then run the same task stock versus tuned and see the difference for yourself."

The session belonged to Code w/ Claude 2026 San Francisco, Anthropic's developer conference. It was set for the morning of May 7, 2026, starting at 10:00AM and ending at 10:45AM, with its session type given as Workshop and Shihipar as its listed speaker.